**New to Claude Code here. After each turn of my `/goal` I see a verdict. What does Claude do with "not yet met" versus "met"?**

Those verdicts come from the evaluator, the model that checks your completion condition when a turn ends and gives a short reason for its answer.

On "not yet met", Claude carries on with another turn and treats the evaluator's reason as guidance for what to do next.

On "met", Claude Code clears the goal and writes the outcome into the transcript. The record says either that the goal was achieved or that it ended at a limit in its condition, such as `or stop after 20 turns`. In the second case the work may be unfinished, so check which of the two you got.